**Two things running at once in a round**

While cases are being scored in the background, a second piece of work can proceed in parallel during a `/claude-api hillclimb` round on a Claude-powered app. The two are started differently. Scoring comes from the eval command, which the main session executes directly and never hands to an `Agent` subagent, however long it takes. The parallel work goes to the single subagent that the loop uses, which is called the analyzer.